# Equities, Futures and FX Compared in LSEG's `/analyze-option-vol`

The `/analyze-option-vol` command belongs to the LSEG Financial Analytics Plugin, a partner-built plugin in Anthropic's anthropics/financial-services GitHub repository. Using LSEG tools for volatility surfaces, option pricing and historical data, it builds a vol surface for an underlying asset, prices options with full Greeks (price sensitivities such as delta and gamma), and sets implied volatility against realized volatility. Asset class matters at two points in the workflow: the identifier the user supplies and the surface tool that is called.

| Asset class | Identifier format | Examples | Surface tool |
|---|---|---|---|
| Equities and indices | RIC | "VOD.L@RIC", ".SPX@RIC" | `equity_vol_surface` |
| Futures | RICROOT | "ES@RICROOT", "CL@RICROOT" | `equity_vol_surface` |
| FX | ISO pair | "EURUSD", "USDJPY" | `fx_vol_surface` |

Three formats map onto two tools. Futures have their own identifier format but share `equity_vol_surface` with equities and indices, and only FX uses `fx_vol_surface`. The command instructs Claude to determine the asset type during input gathering in order to pick the right one.

## What stays the same

A volatility surface describes implied volatility across strikes and tenors, a tenor being the time to expiry. Whichever tool generates the surface, the command extracts the same three measures from it:

- ATM vol at each tenor, which is the at-the-money implied volatility.
- The 25-delta risk reversal, a measure of skew between calls and puts.
- The 25-delta butterfly, a measure of the curvature of the smile.